**An image in a system message fails to compile in TypeScript**

After upgrading to the Anthropic TypeScript SDK v1 for Claude API version `2026-10-21`, a literal such as `{ role: "user", content: "Hello, Claude" }` still passes the compiler, since only the types changed. An image block placed in a system-role message does not. System content is limited to a string or text blocks, plus `tool_addition` and `tool_removal` blocks in `beta`. The responsible types are `SystemMessageParam` and `BetaSystemMessageParam`; the beta one is the only role type with `clear_at` and `output_config`, and its `content` is optional.